`/proposal-builder` is a workflow in Claude for Small Business that writes proposals. The owner first attaches a voice memo, photos, or an RFP (request for proposal), or pulls a call transcript. Claude turns that material into a branded proposal priced from the owner's past jobs. The draft then waits for the owner's edits, and it goes out for signature once the owner approves it. The request can be phrased as "turn this into a proposal".